In a genomics lab's analysis assistant, Claude exports a variable holding the reference data path, and the very next command finds that variable empty. The developer had copied her shell handler from Anthropic's orchestration mode example for the Claude API.

That Python example deliberately simplifies things. For clarity, it starts a fresh subshell for every bash call, so nothing set in one call carries into the next. The contract of the Anthropic-defined `bash_20250124` tool describes a persistent session instead.

For production, the lab should back the tool with a long-lived shell that receives each command in turn. Working directory, environment and the tool's `restart` action then behave as documented. The example's handler only answers a restart with "Shell restarted.", since it keeps no session. Its commands also run without a sandbox, with the permissions of the launching process.